**From 3.92 to 7.86 on a Claude prompt evaluation**

An evaluation score climbed from 3.92 to 7.86 in a test of a prompt asking Claude for an athlete's one-day meal plan. The lower number belonged to a baseline prompt without guidelines. The higher number, over twice as large, came after the prompt listed requirements for the output, including an accurate daily calorie amount and meal timing. The change behind the gain, reported in the Claude with Amazon Bedrock course on Claude Academy, was the addition of quality guidelines.